**Q: Our alerting tool has no Claude Code channel plugin. If I write one, do I just pass it to `--channels`?**

You can build your own channel (an MCP server that pushes events into a running Claude Code session), but during the research preview `--channels` only accepts plugins from the Anthropic-maintained allowlist, or from your organization's list if an admin set `allowedChannelPlugins`. With anything else, Claude Code starts normally and the channel doesn't register.

To test your channel, pass it to `--dangerously-load-development-channels` in the `plugin:<name>@<marketplace>` or `server:<name>` form. That flag works even though `claude --help` doesn't list it during the preview. When your organization's `channelsEnabled` managed setting is off, all channels are blocked, including the development flag.